**Base URL, key and model name: the settings for OpenAI SDK compatibility**

The base URL, the API key and the model name are the three settings that change when an official OpenAI SDK calls Claude. The base URL points to the Claude API (`https://api.anthropic.com/v1/`), a Developer API key from the Claude Console takes the place of the OpenAI key, and the model becomes a Claude model such as `claude-opus-5-6`. One condition adds a fourth change: a personal or service account key scoped to the organization requires the `anthropic-workspace-id` header on every request, which can be set as a default header on the client.